**We run several workers that each cache the customer's OAuth refresh token. With other providers a stale one just got rejected. Same here?**

The consequence is heavier with Linked billing, in the Claude Platform OAuth beta. If your back end reuses a refresh token more than 30 seconds after that token's first use, the customer's connection to your app ends. One worker presenting a cached token that another worker used a minute earlier is enough.

The customer won't hear about it from Anthropic, because this way of ending a connection sends no email. Requests billed to them are then typically refused within about 10 seconds, with `user_profile_billing_not_authorized`, unless a new connection has replaced the ended one. Coordinate your workers so that none sends an already used refresh token after that 30-second mark.